Daily digests, nightly data syncs and weekly compliance scans share a shape: the job runs on a clock and files its report unattended. On Claude Managed Agents, such a sweep can later gain outcome grading on each run, notifications through webhooks, and a limited-networking allowlist. The scheduled-deployments docs and launch blog supply the official basis for the pattern. Anthropic's launch-your-agent skill presents it to founders, through its examples bank, as the "Recurring compliance / digest scan" archetype.